**A key that reads the feed but not the results**

If a collector already pulls Activity Feed events and you now want it to run the daily Security posture check, its permissions may be incomplete. Feed access comes from `read:compliance_activities`, which does not address the second Compliance API source, the Security posture endpoint; that one calls for `read:compliance_org_data`. You can hold both scopes or use `read:org_audit`, which is accepted for each. The credential carrying them is a Compliance Access Key that covers the organization.